Any `mail` setting other than the password, once present, makes three settings mandatory on a self-hosted Claude Managed Agents server: `mail.host`, `mail.from` and `mail.recipients`. If one of them is missing, the server doesn't start. This settings file fragment triggers the failure, because it sets `mail.username` and `mail.host` but has no `from` or `recipients`:

```yaml
mail:
  host: smtp.example.com
  username: mailer
```

Optional settings such as `mail.port` have the same effect as `mail.username`.